**Reading a comment from the text in Claude Docs**

To read what someone wrote about a phrase in Claude Docs, place the cursor in that phrase, leave nothing selected, and press Cmd+Option+M (Ctrl+Alt+M on Windows). Escape brings the cursor back, and repeating the shortcut from the text opens the next comment on those words. German, Russian, Greek, and some other Windows layouts are an exception: the shortcut adds comments to a selection but fails to open existing ones. With those layouts, press Escape to leave the text and Tab until you reach the comments beside it.